**Q: I'm new to Zoom Rivet. How do I get my code to run when something happens in Zoom, like a person clicking a button or typing a slash command?**

You register a listener. Rivet module clients expose a `webEventConsumer`, and the Zoom plugin's rivet-sdk skill shows this generic form, which takes an event name and a handler:

```js
webEventConsumer.event("event_name", handler)
```

Here `"event_name"` is a placeholder for the event you want to handle. The skill also names shortcuts: `onSlashCommand`, `onButtonClick` and `onChannelMessagePosted`. The first two match the slash command and button click cases you mention. These shortcuts are for use where available, so check that the one you want exists for your case, and otherwise use the generic `event` form.